A backend engineer at a fitness company gets a message from the mobile team: their iPhone app, built on Zoom's Video SDK, is rejected with an authentication error each time a member tries to enter a live class. He wants to know what to inspect first.

For a join that fails with a token or auth error, the iOS troubleshooting guide in the Zoom plugin's Video SDK skill (part of Anthropic's `knowledge-work-plugins` repository) names two checks. The first is the token itself: validate who issued it, whether it has expired, and whether it is paired with the right Video SDK key. The second is consistency between systems: the backend and the app must use the same environment and project credentials. So the engineer inspects the token's issuer, expiry and key pairing, then compares the credentials configured on his server with those in the app.